A tester on Mei's team types three quick corrections into a travel-planning chat while Claude is still working on an itinerary. She expects three separate replies and gets one combined answer, so she files a bug.

The behavior is expected. The app uses streaming input in the TypeScript Agent SDK, where an async generator passed as the `prompt` of `query()` yields each user message. Messages pushed to that generator during a response can share a single response.

Mei has two options. To control when Claude reads a message that arrives mid-response, she sets the `priority` field on that message. To give every message a response of its own, she makes the generator hold the next message until the previous response's result message arrives: the generator awaits a promise, and her `for await` loop over `query()` resolves it on seeing that result.